Keeping an admin token away from an intermediary server requires a look at the shell before Terraform runs. The beta `anthropics/anthropic` provider can deliver an `org:admin` token, the organization-level Claude API credential, to whichever proxy or gateway is named in `ANTHROPIC_BASE_URL`. The safeguard applies command by command: a plan, an apply and a destroy each begin with `env -u ANTHROPIC_BASE_URL`, as in `env -u ANTHROPIC_BASE_URL terraform destroy`.